A program in a session behind Claude Code's self-hosted Agent Proxy can get a 403 when it calls the Claude API with another organization's key, and your Claude Console keys count as another organization's. Allowing an organization lets all sessions behind that proxy send data to it, so allow only ones you control. The organization's full ID goes, comma-separated from any others, into `SELF_HOSTED_AGENT_PROXY_EXTRA_ALLOWED_ORG_IDS`, which is unset by default. Some calls with a listed organization's key can still fail.

```bash
export SELF_HOSTED_AGENT_PROXY_EXTRA_ALLOWED_ORG_IDS="<organization-uuid>"
```